Suppose each of your teams needs Claude to work with its own GitHub code from Slack, and you want your internal tooling to control the repository grants. The object that carries those grants is a Claude Tag Bundle, which takes effect in the places in Slack where you attach it. Your tooling reads and replaces the Bundle's repositories through the Claude Tag API (beta, Claude Enterprise organizations only).